# Troubleshooting authentication on remote managed MCP servers (Claude Desktop on 3P)

These entries cover remote servers in `managedMcpServers` that authenticate with a headers helper (the executable in `headersHelper`) or a TLS client certificate (mutual TLS).

**The server shows as needing authentication, and it uses a headers helper.** Claude Desktop displays this state when the helper fails while the server is connecting. A failure on an open connection looks different, because the app then keeps the headers it already has.

**The helper runs more often than expected.** Besides its scheduled refresh, the helper runs again whenever the server answers HTTP 401 or 403. The request is retried once, and only if the headers changed.

**Headers are close to expiry before new ones arrive.** Headers last `headersHelperTtlSec` seconds (default 300), and the helper re-runs `headersHelperRefreshBufferSec` seconds before they expire (default 60). Raise the buffer above the helper's typical runtime.

**A mutual-TLS server logs refused connections.** This is expected. Each time, Claude Desktop makes its first attempt without a certificate and then connects again with one.

**The client certificate is never presented.** Check how the server answers the first attempt. The second attempt happens only if the server rejects the TLS handshake, resets the connection, or answers HTTP 400, 403, 495, or 496. Any other answer, such as HTTP 401, means no certificate is sent.

**Test this connection passes, but the mutual-TLS setup is unconfirmed.** The button in the in-app configuration window can pass whether or not the server accepts connections without a certificate. Also check that the server connects under **Plugins > Your plugins > Show all**.